**Identifying a failed Compliance Settings update**

When a request to turn the Compliance API on or off fails, the failure may be one of the general HTTP errors that any Claude API method can return, or it may be specific to `POST /v1/organizations/compliance_settings`. A 403 response can carry the code `sandbox_egress_restricted`. A 400 response can carry `compliance_api_in_use`, used when a feature that needs the Compliance API blocks disabling it. The Update Compliance Settings endpoint places these codes in the response body at `error.details.error_code`.